**Q: Claude Desktop runs on my machine, so a custom connector's traffic comes from my machine too, right?**

It doesn't. With a custom connector, Claude reaches the remote MCP (Model Context Protocol) server from Anthropic's cloud infrastructure, not from your device. That is true on every Claude client, including claude.ai, Claude Desktop, Cowork, and the mobile apps.

Claude Desktop and Cowork do run on your computer, but remote connectors are configured and brokered through your Claude account. The connection therefore originates from Anthropic's servers and not from your machine's network interface. When you troubleshoot a custom connector, the question to ask is whether Anthropic's servers can reach the MCP server, since your own computer's access to it doesn't settle anything.